`kubectl scale` with `--replicas=0` begins the shutdown of an old Helm install when a Claude Enterprise MCP tunnel marked "This is a beta tunnel" is replaced. A wait for the gateway pods to be deleted follows, and the uninstall runs only if that wait succeeds. Use the old install's own name, shown here as the default `mcp-tunnel`, and never `mcp-tunnel-3`, which names the new install.

```bash
kubectl -n mcp-tunnel scale deployment/mcp-tunnel --replicas=0
kubectl -n mcp-tunnel wait --for=delete pod --timeout=330s \
  -l app.kubernetes.io/instance=mcp-tunnel,app.kubernetes.io/component=gateway &&
  helm uninstall mcp-tunnel -n mcp-tunnel
```

After a timeout, look for a stuck pod with `kubectl -n mcp-tunnel get pods` before rerunning.